**`thinking`: one field, model-specific results**

`thinking` is the name of the field through which a developer configures thinking on the Claude API. Its values do not carry one fixed meaning, because what a value does depends on the Claude model that receives it. The configuration also involves display defaults, along with limits that take effect when thinking is in use. A full description of a thinking setup therefore has four parts: the value of `thinking`, the model handling it, the display default, and the applicable limits.